**Q: Our support bot runs on Claude Managed Agents, and it should open a human ticket whenever Claude's turn is refused. What do I test in the event?**

Test two fields on the `session.status_idle` event, which Claude Managed Agents uses to report a refusal. The turn counts as refused if `stop_reason.type` equals `refusal` or if `stop_details.type` equals `refusal`. Join the two checks with "or", because either field can be the only sign. Every turn that wasn't refused has `stop_details` set to `null`, so guard against that before reading its `type`. In Python, with the event parsed into a dictionary:

```python
def was_refused(event: dict) -> bool:
    reason = event.get("stop_reason") or {}
    details = event.get("stop_details") or {}
    return reason.get("type") == "refusal" or details.get("type") == "refusal"
```

If the agent uses async tools, later idle events can repeat a refusal, so take care not to open duplicate tickets.